**`ai.mongodb.com` and Atlas model API keys**

`ai.mongodb.com` is the host that accepts model API keys from MongoDB Atlas, the credentials used to access Voyage AI embedding models. For example, embeddings requests to the Atlas Embedding and Reranking API go to `https://ai.mongodb.com/v1/embeddings`. There is one exception to the rule: a key that is scoped to a geography uses the endpoint of that geography instead of this host.